A game developer regenerates a bulky level-data file that she had earlier told Claude Code not to read. When she opens the pane of uncommitted changes, the file is missing from the list, and she asks how the pane knows about her rule.

The pane is the `diff` mod, the Claude Code plugin that provides `/diff`, with hooks written as functions `($, e, next)`. It calls `$.tool.check` for three tools: `Read`, `Grep` and `Glob`. It also calls `$.state.get` to get the added folders, which are in the engine's `rules`.

What she sees is intended. As in Claude Code's built-in panel, files under a `Read` deny rule are left out and counted as read-denied. Files whose rules can't be checked are left out too and counted as not shown.